The Configuration Interaction Audit in the Claude Security plugin for Claude Code does not count a combination of options as a finding when the developer anticipated its joint effect, whatever that effect is. Anticipation shows in any of three ways: configuration validation rejects the combination, the program warns about it at startup, or the documentation describes the joint effect. Claude records such a combination as known and moves on. Known combinations prove coverage but are kept out of the findings.